**Q: Whenever I have Claude Code dig through our huge repo, the context fills up with file contents. How do experienced users avoid that?**

Hand the exploration to a subagent. A subagent reads files in its own context window and reports back a summary, so only the findings reach your main conversation instead of every file read. You can request one in plain language:

```text
use a subagent to investigate how our auth system handles token refresh
```

The subagent does the reading on token refresh, and your session receives the summary. Claude Code also lets you define custom subagents that have their own tools and prompts.